**Security briefing: how bump-plugin-shas handles contributor input**

*Subject.* `bump-plugin-shas`, a composite action in `anthropics/claude-plugins-community`, clones external marketplace plugins at their newest tracked commit and opens a pull request that updates their pinned SHAs. It runs with `contents: write` and `pull-requests: write` permissions, and it works with values that contributors control. Its README describes the security posture as the same as step 30 of the companion `validate-plugins` action.

*Checks before the shell.* A marketplace entry's `url` and `path` come from contributors. Both are validated against the host allowlist and the metacharacter blocklist before they are used in any shell command. The allowlist is set by the `allowed-hosts` input, which defaults to `github.com gitlab.com bitbucket.org` and is the same SSRF allowlist that `validate-plugins` uses.

*Command construction.* All interpolations into shell commands are quoted with `--` markers. The path that a plugin is cloned into is derived from the entry's index and never from the plugin's name, so the name plays no part in choosing where the clone is written.

*Treatment of cloned content.* The only thing that runs against a cloned repository is `claude plugin validate`. No code from the cloned repository is executed.

*Shared implementation.* The repository's three marketplace CI actions (`validate-plugins`, `bump-plugin-shas` and `scan-plugins`) all reuse `validate-plugins/lib/common.sh` for these safety predicates: the host allowlist, the metacharacter blocklist and the quoting and `--` discipline.